`last_activity_date` depends on which mode a List User Activity request uses. This Claude API endpoint, `GET /v1/organizations/analytics/users`, serves Claude Enterprise organizations with a `read:analytics` key. In single-day mode, where the request gives `date`, the field equals that `date`. In date-range rollup mode it is the latest day the user was active between `starting_date`, which is included, and `ending_date`, which is excluded. It never falls before the start of the window. The field is omitted while last-activity reporting is not enabled for the organization.